**Where to allow the HTTPS host after moving Git off SSH in Claude Desktop**

To allow an HTTPS host while switching Azure DevOps or AWS CodeCommit away from SSH, an administrator edits the list that matches the deployment. On Claude Desktop on third-party (3P), the configuration calls it `allowedEgressHosts` or, by its earlier name, `coworkEgressAllowedHosts`; the Enterprise Admin Console shows it at **Organization settings > Desktop 3P > Capabilities > Allowed egress hosts**. For Claude for Government, the admin portal path is **Settings > Config > Sessions and access > Allowed network hosts**, and its contents can vary by organization and directory group.